**Q: Writing onboarding notes for a mixed team on macOS, Linux and Windows laptops. Is there one install line for Anthropic's `ant` CLI that I can give everybody?**

The curl installer covers macOS, Linux and WSL, and it installs the latest version:

```bash
curl -fsSL https://platform.claude.com/install/ant.sh | sh
```

Mac and Linux users run it as is. For the Windows laptops, tell people to run the command inside Windows Subsystem for Linux (WSL).

Add one caution for the Windows group. Anyone who signs in with the `ant` CLI inside WSL should run their code inside WSL as well, so that the code finds the sign-in. This installer also satisfies the latest-version requirement for signing in to a Claude Console organization with the `org:admin` scope.